Aisha has hand-written a small TypeScript type to describe just the inputs of a tool call in the Model Context Protocol (MCP), because the version of the types she learned from buried them in the request object. She asks whether the protocol has a name for that shape.

SEP-1319, the MCP proposal created on 2025-08-08, gave it one. The `tools/call` parameters became a top-level schema:

```ts
export interface CallToolRequestParams extends RequestParams {
  name: string;
  arguments?: { [key: string]: unknown };
}
```

The method definition then only refers to that schema:

```ts
export interface CallToolRequest extends Request {
  method: "tools/call";
  params: CallToolRequestParams;
}
```

The parameter schema extends `RequestParams`, while the method type extends `Request`. Because SEP-1319 is Final and kept as a historical record, Aisha should confirm the present fields against the current MCP specification before replacing her own type.